A freelance translator has never used an AI assistant and has only a Free Claude account. He keeps putting off training because he assumes he must first pay for a subscription and pick up some background knowledge.

Neither step is needed to start Claude 101 on Claude Academy. The course requires a Claude account on any plan: Free, Pro, Max, Ultra, Team, or Enterprise. It asks for no prior experience with Claude or other AI assistants.

One limit affects him. A few features in the course need a paid plan to try hands-on: Cowork and Research (Pro, Max, Ultra, Team, and Enterprise plans) and Enterprise Search (Team and Enterprise plans). Each lesson notes where this applies, so he can begin on his Free account and see which features he can't yet try himself.